Workload authorization grants in self-hosted Claude Managed Agents add to the list of receivers, the systems that check agent tokens against your published keys. Each authorization server counts as a receiver in a planned signing key change or a leak, and so does the client registration for each `client_id` setting. Send every authorization server's administrator each key set that you publish.